When a request arrives without enough paperwork, a nurse reviewer has to tell the provider what to send and by when. He wants the letter to state both items for each case. In the Prior Authorization Review skill, a Claude Code skill in the anthropics/healthcare repository, this is the pend letter.

Pend letter templates have two placeholders of their own. `[DOC_REQUESTS]` is replaced with a formatted list of required documentation. `[RESPONSE_DEADLINE]` is replaced with the date, in MM/DD/YYYY format, by which the information must be submitted. His template includes:

```
Please submit the following documentation:
[DOC_REQUESTS]
Submit by: [RESPONSE_DEADLINE]
```

Both placeholders are for pend letters only. He saves the file with "pend" or "pending" in its name, such as `medicaid_pend_notification.txt`, so the skill finds it.